**Will filtering on `system_actor` catch every memory migration event?**

*I want to count Compliance API Activity Feed memory activities caused by Anthropic's bulk migration off the legacy memory experience. Plan: keep rows where the actor is a system one.*

That filter catches only the newer ones. Starting September 28, 2026, the Activity Feed recorded a `system_actor` on memory activities from that bulk migration, with the actor's `service` set to `memory-migration`. Before then, the same kind of activity had a `user_actor` for the user who owns the memory. Anthropic did not relabel activities that were already recorded, so migration activities from before the change still show the `user_actor`. Match on `service` equal to `memory-migration`, and treat the result as incomplete for the earlier period.